At 285 tokens, the smallest listed tool use system prompt on the Claude API belongs to two models, Claude Opus 5.6 and Claude Sonnet 5.6. This prompt is what the API includes on its own to enable tools, and the count is for requests with at least one tool and a `tool_choice` of `auto` or `none`. Under the same conditions, 286 tokens is the count on Claude Opus 5.5 and Claude Sonnet 5.5. An `any`/`tool` figure is not listed for any of the four.